A clinical data manager building case report forms asks what "reduce 1 level" means in numbers. The clinical-trial-protocol skill in Anthropic's anthropics/healthcare repository defines the steps with a dose level table that Claude generates in protocol Section 6.2 when dose modifications are required. The template has four levels:

| Dose Level | [Drug Name] Dose | % of Starting Dose |
|---|---|---|
| Level 0 (Starting) | [Full dose, e.g., 200 mg] | 100% |
| Level -1 | [Reduced dose, e.g., 150 mg] | 75% |
| Level -2 | [Further reduced, e.g., 100 mg] | 50% |
| Level -3 | Discontinue | 0% |

One reduction from the start gives 75%, two give 50%, and the third step ends treatment. The milligram amounts are placeholder examples, to be replaced with the study drug's doses in a protocol that remains preliminary.